Scanned forms come with different labels each time, such as "Order date" on one and "Reference" on another. Claude structured outputs cannot return those labels as object keys, because Claude is limited to keys that the schema lists. The labels can be returned as data, though: one item per label, with the label in `key` and its content in `value`. Claude 5.5 and earlier models differ on some rules. The schema is an array of pairs:

```json
{"type": "array", "items": {"type": "object", "properties": {"key": {"type": "string"}, "value": {"type": "string"}}, "required": ["key", "value"], "additionalProperties": false}}
```